**Review of a draft help request about a linked cloud account**

Tomás drafted this note after a refresh of his company's linked AWS account went wrong in Anthropic's Verification Portal, the place where cloud accounts are linked:

> Hi, Refresh gave us an error about our org being managed somewhere else. Can you fix it?

His teammate Hana left three comments.

**Comment 1: try the admin route.** The error on Tomás's screen read “The Claude Platform organization on this account is already managed under another Verification Portal profile”. That message has two remedies: sign in as an admin of that Claude Platform organization, or contact Anthropic support. Tomás answered that he has no admin sign-in for it, so he kept the second option.

**Comment 2: three details are missing.** A request about a linked cloud account should state the organization's name, the ID of the account, and the exact message received. The draft has neither the name nor the ID, and it paraphrases the error where it should quote it.

**Comment 3: send it to the right place.** For the “already managed” message, the contact is Anthropic support, at https://support.claude.com/en/articles/9015913-how-to-get-support. For further help with linking in general, the company's Anthropic account team is also a contact, and the same three details belong in a note to them.

The revised request, with the ID left as a placeholder here:

> Organization: Larkfield Logistics
> AWS account ID: [account ID]
> After clicking **Refresh** on this linked account, we got this message: “The Claude Platform organization on this account is already managed under another Verification Portal profile”.